Yuki audits the dependencies of every third-party automation before her infrastructure team adopts it. For the GitHub tool that lets Claude answer questions and change code on pull requests, she wants to know what it rests on.

The documentation of Claude Code Action, kept in the GitHub repository anthropics/claude-code-action, states that the action is built on top of another repository, `anthropics/claude-code-base-action`, found at https://github.com/anthropics/claude-code-base-action. Claude Code Action is the general-purpose Claude Code action for GitHub pull requests and issues, which responds to `@claude` mentions and issue assignments. For her audit, Yuki should record both repositories, noting that `anthropics/claude-code-base-action` is the foundation and anthropics/claude-code-action is the action built on it.